The `managed-agents-2026-04-01` beta header is the one associated with event deltas, the Claude Managed Agents feature that renders an agent's response as a live preview during generation. The feature's status is beta on each platform that supports it. Those platforms are the Claude API, Amazon Bedrock, Claude Platform on AWS, and Claude Models on Google Cloud (Anthropic managed).